Users of the Chat SDK × Claude Managed Agents quickstart see that research is under way through two signals. The durable one is the agent's "on it" acknowledgment, which `setup/agent-config.ts` prompts and which arrives as a genuine `agent.message`. The other is a working indicator that lasts the entire research run with no extra plumbing: the `status` from `useChat` is read off the response itself and remains `"streaming"` between the adapter opening the stream and the end of the turn. There is no typing indicator on web, because the Chat SDK web adapter treats `startTyping` as a no-op.